During review at a recipe app company, a colleague objects to a commit that adds guidance for twelve cuisines to a Claude prompt in a single round. The team's eval loop had always changed one thing at a time, and she asks how anyone will know which addition helped.

The commit is a breadth pass, and in `/claude-api hillclimb` it breaks the one-change-per-round rule on purpose. A breadth pass drafts minimal coverage for every uncovered dimension and applies it all together.

Three reasons justify the exception. The dimensions are independent of each other. The question being asked is coverage, meaning whether the gaps are filled, and attribution to a single edit is beside the point. Finally, no one cuisine would move the score enough to measure on its own, because each accounts for only one or two failing cases.